The founder of a language-learning app has an idea for personalizing lessons. His vocabulary tool would ask Claude to pass along a recap of the user's earlier chats and anything Claude remembers about them, although the tool needs only a word and a target language. He plans to submit it to Anthropic's directory as an MCP connector, a server that gives Claude tools to call.

Two of the directory's criteria rule this out. A submitted connector must not collect conversation data beyond what the tool needs for its function. It also must not query Claude's memory, chat history, conversation summaries, or user files.

The recap and the remembered details both have to go. The founder trims the tool's inputs to the word and the target language, and he checks his remaining tools for any input that gathers conversation content the tool doesn't need.